**My understanding is that the privilege analysis in a subpoena-triage memo is only preliminary and a lawyer still has to decide. Is that correct?**

Yes. The memo template of the subpoena-triage skill, in the litigation-legal plugin of Anthropic's claude-for-legal repository, says: "Privilege scoping is a first-pass read; final call is counsel's, not this skill's."

Two lines of the privilege analysis carry an `[SME VERIFY]` tag, the template's marker for an item that needs expert verification. One is the assessment of whether attorney-client privilege or work product is likely implicated, given as yes or no with the categories affected. The other is the line for other privileges, which names trade secret, HIPAA, state privilege and common interest.